**`TaskUpdate` output in the Python Agent SDK**

After patching a task, the `TaskUpdate` tool in the Claude Agent SDK for Python returns this dict:

```python
{
    "success": bool,
    "taskId": str,
    "updatedFields": list[str],  # Names of fields that changed
    "error": str | None,
    "statusChange": {"from": str, "to": str} | None,
}
```

The `updatedFields` list names the fields that changed, `error` is a string or None, and `statusChange` is either a dict with `from` and `to` strings or None. The tool is available by default only on Claude Opus 4.7, Claude Sonnet 4.6, Claude Haiku 4.5 and earlier models in Claude Code v2.1.268 and later; opt in for the rest.